Before an AI tool is connected to patient records from a clinical study, a head of clinical data management wants a concrete list of safeguards to confirm. Anthropic's Enterprise AI Transformation Guide for Life Sciences gives four for AI that touches patient data in clinical research: appropriate agreements with vendors who access protected data, encryption in transit and at rest, role-based access, and breach-notification procedures. Encryption in transit and at rest covers data both while it moves and while it is stored. The reason, per the guide, is that privacy frameworks may apply in these cases, including GDPR in Europe and HIPAA in the United States. The guide adds that patient data minimization and purpose limitation should be treated "as design principles, not afterthoughts." He therefore settles how little data the tool needs, and what it may be used for, while the system is still being designed.